**End date of a Security posture attestation**

The end date is the day from which an attestation stops being in effect, starting at 00:00 UTC. The Claude Compliance API Security posture response does not include it, so the attestation's `state` is what decides whether the attestation counts. An end date that was saved is available as `review_date` on the attestation activity. The date is not the only limit: on an automatic control, an attestation is also out of effect while the value read by the check differs from the value it was saved on.